Three is the maximum number of follow-up offers Claude should make once it has built a new skill for an owner, and anything the owner turned down earlier in the same session is left out. The candidates include "brief me", for getting the new output into the daily picture, and "Monday brief", for a skill that should feed the weekly one, alongside `build-connector` for an unconnected tool. These limits and suggestions close out the `build-agent` skill in Anthropic's Small Business plugin.